Fewer stops for approval are part of a handoff in which the tests come before the implementation. The order is fixed: Claude Code is first asked to write the failing tests from the spec, and it is then asked to keep building until they pass. Participants practice this tests-first handoff in Claude Code, Level 2, a workshop from Anthropic.